**Q: Does Claude Code's `--channels` flag work if I authenticate with an API key from the console? A colleague told me it doesn't.**

Your colleague's information is out of date. Claude Code 2.1.128 (May 4, 2026) made `--channels` work with console authentication, meaning API key authentication. One condition applies: console organizations that have managed settings must set `channelsEnabled: true` to enable it. If you're on 2.1.128 or later and the flag isn't working, find out whether your organization uses managed settings, and if so, ask whoever maintains them to add `channelsEnabled: true`. Running `claude --version` shows which version you have.